**Q: If I set up an Azure Key Vault key for our long-running Claude Platform workspace, all the old data moves over to our key, right?**

No. With customer-managed encryption keys (CMEK) on Claude Platform, existing data stays under Anthropic's key. For that reason the ideal choice is a new workspace, not one that has already accumulated data. The workspace you use must also be one that retains data, so confirm that before you begin the Azure Key Vault setup.

Claude Enterprise has a different item to check in advance. Some features turn off or change under CMEK, and you should know which ones are affected before you put an Azure Key Vault key to use there.